Reading a property from `null` breaks a handler, and Claude Managed Agents returns `null` in one refusal-related field whenever a turn wasn't refused. That field is `stop_details`, which has content only on turns that a safety classifier declined. Handle the empty case without treating it as an all-clear: a refused turn may be marked solely by `stop_reason.type`, so that value still needs a look. In TypeScript:

```typescript
const detailType = stop_details === null ? null : stop_details.type;

// A null stop_details doesn't settle the question.
const refused = detailType === "refusal" || stop_reason.type === "refusal";
```